**Q: Sample prompts for the IHME GBD connector?**

The Claude marketplace listing for IHME GBD, which connects Claude to the Institute for Health Metrics and Evaluation's Global Burden of Disease (GBD) data, gives four example questions:

- "What are the top causes of death in Nigeria?"
- "How has life expectancy in China changed over time?"
- "Which risk factors drive the most cardiovascular disease in Latin America?"
- "Compare child mortality across India's states."

The examples cover different kinds of request: leading causes of death in one country, a trend over time, risk factors for a disease across a region, and a comparison among the states within a single country. All four are written in everyday language, since the connector needs no special commands.